The `name` field in the YAML frontmatter of `SKILL.md`, the top-level file of an Agent Skill bundle, is constrained when you version a custom Skill through the Claude Skills API. In the new version's `SKILL.md`, `name` must match the name the Skill already has. Since each version is a full upload of the Skill's files, `SKILL.md` is sent again every time, and its `name` has to stay the same.